Three things are examined before a skill reaches a whole team at Miro. The first is whether the skill cites sources, the second is whether it respects data boundaries, and the third is whether it conflicts with another skill. Kate Hostetler, a Senior Product Marketing Manager there, told Anthropic about this review of shared Claude Cowork skills and called it a quality pass. It takes place ahead of the team-wide rollout.